Opus, Sonnet and Haiku each have models that support async tools, the Claude Messages API feature for answering a slow custom tool call with `status: "running"` and sending its result later. Support begins with Claude Opus 4.8 and extends to newer models.

- Opus: `claude-opus-4-8`, `claude-opus-5`, `claude-opus-5-5`, `claude-opus-5-6`
- Sonnet: `claude-sonnet-5`, `claude-sonnet-5-5`, `claude-sonnet-5-6`
- Haiku: `claude-haiku-5-5`

On a model older than Claude Opus 4.8, a request with the wait tool, a running result or a late result returns a 400 error.